Oren manages a small recording studio and wants to leave a Mac running overnight so his engineers can text Claude Code while he is asleep. He asks what safeguards apply when nobody is watching the machine.

The listing for the iMessage plugin for Claude Code calls security a core design principle, and three of the measures it names bear on his question. First, a static mode locks down access at boot and is meant for unattended operation, which is Oren's case. Second, the plugin's file sending blocks config directory paths, so files at those paths are not sent out. Third, pairing codes, used in the plugin's code-based pairing to approve a contact, expire after one hour. An engineer who waits longer than an hour will find the code expired. Pairing, allowlists and policy are managed with the `/imessage:access` command.